**How to set a workspace rate limit on a group that has no override yet (Python SDK)**

The Rate Limits API, part of the Claude Admin API, changes a workspace's limits one rate limit group at a time. A group is a set of limits shared by some models or by a category such as web search. These steps need Admin API credentials; the default Python client reads an Admin API key from `ANTHROPIC_API_KEY`. They don't work on Claude Platform on AWS, where setting workspace rate limits is unavailable.

1. Find the group's `rate_limit_id`. The plain workspace list shows only groups with overrides (values stored on the workspace), so call `/v1/organizations/workspaces/{workspace_id}/rate_limits` with `include_inherited=true`. That response lists the groups you can set limits for. The `id` of the group's entry from the organization rate limits endpoint also works.
2. Repeat the lookup in every organization you manage, because the `rlt_...` IDs differ from one organization to another.
3. Send a `POST` to `/v1/organizations/workspaces/{workspace_id}/rate_limits/{rate_limit_id}`. The Python SDK wraps it in `update`, which takes the rate limit ID as a positional argument and `workspace_id` as a keyword:

```python
import anthropic

client = anthropic.Anthropic()

entry = client.organization.workspaces.rate_limits.update(
    "rlt_01NwFawrTvAijwqn8AjKVBPS",
    workspace_id="wrkspc_01JwQvzr7rXLA5AGx3HKfFUJ",
    limits=[{"type": "requests_per_minute", "value": 2000}],
)

for limit in entry.limits:
    print(f"{limit.type}: {limit.value}")
```

Here the ID names the Claude Opus 5.5 group of an example organization, and the call stores an override of 2,000 requests per minute. Only `requests_per_minute` is named in `limits`, so the group's other limiter types stay at their current values.